**Does putting Sonnet workers under an Opus lead actually save money, or do I just lose quality?**

On Anthropic's defect-search benchmark, a roughly 22-million-token bug hunt on Claude Managed Agents, it saved money. A Claude Opus 5.5 orchestrator at `high` effort, delegating each part to Claude Sonnet 5.5 subagents, scored a mean F1 of 0.831 for $139 per run.

Claude Opus 5.5 working alone at `medium` scored 0.827 for $200. The pairing cost 31% less, and its 0.4-point edge had a 95% interval from 1.1 lower to 1.9 higher, so the two were about level.

Against Opus 5.5 alone at `high` (0.850, $236), there was a real tradeoff: the pairing scored 1.9 points lower and cost 41% less.